The National Domestic Workers Alliance (NDWA) works for the respect, recognition, and rights of nannies, house cleaners, and home care workers. It was founded 19 years before Anthropic published its customer case study about the organization. According to that case study, NDWA has built a community of roughly 400,000 workers. They belong to a domestic workforce that the Economic Policy Institute estimates at 2.2 million people, most of them women and many of them immigrants.